**Why private plugin marketplaces are easy to create, according to Anthropic**

Building a private marketplace across teams, or with outside industry experts, is easy, Anthropic says, because of what is being shared. Each item is a simple, portable file system owned by the customer, and it runs in Cowork as well as in anything built on the Claude Agent SDK. These items are plugins, the mechanism Anthropic describes as making Claude into a specialized agent for a given role or department.